**Q: I want to build a bot for Zoom's team chat and I'd rather begin from working code than from API docs. Does the Zoom plugin for Claude have anything like that?**

Yes. The Zoom plugin is a partner-built Claude plugin in the anthropics/knowledge-work-plugins GitHub repository, meant for planning, building and debugging Zoom integrations. Its team-chat skill includes an example guide titled "Chatbot Setup - Complete Working Example". The guide takes you through creating an interactive Zoom chatbot from scratch in Node.js, and it describes its own code as "complete, production-ready code". The file is at `partner-built/zoom-plugin/skills/team-chat/examples/chatbot-setup.md`.